A solar installer's agent on the Claude API ends its turn with "Do you want me to charge the deposit?" The application unlocks the charge whenever the next message has the `user` role. Then a roof-measurement call finishes, the application sends the result, and the charge is unlocked although the homeowner said nothing.

The measurement is an async tool, whose result can arrive long after its call. Once Claude has ended its turn, an application can send a `user` message that contains only such late results. The user didn't write that message, so it must not count as approval of a risky call in Claude's next response.

The installer should drop the role test. The charge function refuses the call until the application's own records, filled from the homeowner's actual approval, show that the deposit was approved.